**Q: My agent writes a draft report in the morning, and the user asks for edits after lunch. Do I need to save the draft and send it back in? Self-hosted Claude Managed Agents, Kubernetes today and maybe Docker Compose later.**

A: No, provided the draft is in `/workspace` and the follow-up goes to the same session. On both Kubernetes and Docker Compose, `/workspace` is the agent's working directory, and each session has its own volume there. The sandbox that wrote the draft stops when the session goes idle. The next sandbox for that session finds the same files, so the agent can reopen the draft. Volumes aren't permanent: on Kubernetes, one stays until its session ends or passes an idle limit that you set, and Docker Compose has its own removal schedule.